The owner of a small architecture studio is deciding whether to give her freelance developer a week to experiment with Claude. Before she pays for it, she wants a plain list of the kinds of work this could cover.

The developer answers from the Claude Skills Cookbook in Anthropic's anthropics/claude-cookbooks repository. Skills are packages of instructions, executable code and resources that Claude can discover and load dynamically. According to the cookbook, Skills let Claude do four kinds of work:

- create professional documents in Excel, PowerPoint, PDF and Word formats
- perform complex data analysis and visualization
- apply company-specific workflows and branding
- automate business processes with domain expertise

The owner maps the list onto her studio: client proposals fall under documents, project cost figures under analysis, and the studio's house style under branding.